`web_fetch` domains on a Claude Managed Agents toolset are written without a path. An entry like `example.org` meets this rule, while `example.org/reports` breaks it, whether it sits in `allowed_domains` (the only hosts the tool can reach) or `blocked_domains` (hosts it can never reach). The no-path rule is one of the ways Managed Agents differs from the Messages API. Web domain restrictions are in Beta in Managed Agents and need the `managed-agents-2026-04-01` header.